The tier 2 sample is the subset of cases chosen for close reading when auditing an eval for a Claude API application. Its size is 20 to 50 cases. If the cases have a first tag, `tags[0]`, the draw is stratified across that tag's values; if they do not, the draw is uniformly random. The per-case quality checks are applied to this subset. The user should also read a handful of raw cases, since a second pair of human eyes catches problems that no checklist does.